A research lab keeps several machines running all week so that Claude Code cloud sessions have somewhere to execute, although sessions arrive only now and then. The lab's systems engineer would rather start a machine when a session needs one.

On-demand runners in Claude Code self-hosted environments (public beta on Team and Enterprise plans) fit this goal. A runner is the process that executes a session on your infrastructure, and this mode boots one runner per session instead of a fixed fleet.

The engineer runs the orchestrator, a separate, stateless subcommand. It polls Anthropic for spawn requests, and there is one request for each session that is queued with no runner available. For every request, the orchestrator runs a `spawn-runner` hook that she writes. The hook submits a workload to the lab's platform, such as a Kubernetes Job, an EC2 instance or a Nomad dispatch.